A greenhouse-monitoring dashboard lets each site manager type a proxy host and port into a settings screen. Its Java backend asks Claude to summarize the night's sensor readings, and the developer currently rewrites a launch script and restarts the process with new flags whenever the address changes.

The flags work because the Anthropic Java SDK client uses the JVM's proxy settings, such as `-Dhttps.proxyHost`, by default. They aren't the only route, though. The client builder has a `proxy()` method that takes a `java.net.Proxy` object holding the proxy's hostname and port, so the address can be set in code when the client is built:

```java
import com.anthropic.client.AnthropicClient;
import com.anthropic.client.okhttp.AnthropicOkHttpClient;
import java.net.InetSocketAddress;
import java.net.Proxy;

AnthropicClient client = AnthropicOkHttpClient.builder()
    .fromEnv()
    .proxy(new Proxy(Proxy.Type.HTTP, new InetSocketAddress("proxy.example.com", 8080)))
    .build();
```

The dashboard substitutes the saved host and port for `proxy.example.com` and `8080`.